**Which non-promptable example on Claude Platform is restricted on both the input side and the output side?**

The fraud check. Claude Platform sorts offerings into promptable and non-promptable by what end customers can do, and every typical non-promptable example comes with a reason. The fraud check is the only one whose reason is "limited instructions and output" together. On the instruction side, all the end customer does is make a purchase. On the output side, the result is either "Approved" or "declined." The other typical examples carry a single reason: a meeting recap has limited instructions, travel search has limited output, and expense categorization has fixed output. A fraud product that works differently from this typical version is classified by its own behavior.